**For adherence in Section 8.2 of the anthropics/healthcare protocol template, is pointing to another section enough? And what about adverse events?**

A cross-reference works for adherence. In the template from the clinical-trial-protocol skill, the assessment of study intervention adherence in Section 8.2 (Safety and Other Assessments) may instead refer to Section 6.4, Study Intervention Compliance. For the assessment of adverse events, the writer should describe provisions for follow-up of ongoing adverse events and serious adverse events (AEs/SAEs). Section 8.2 should also discuss the results of any study-specific procedures that will be provided to participants, for example radiographic or other imaging or laboratory evaluations.